**US State Regulators in the reg-feed-watcher Source Catalog**

The regulatory-legal plugin in Anthropic's claude-for-legal repository includes a skill called reg-feed-watcher, and that skill has a source catalog listing the regulator feeds a user can choose to watch. Its URLs were verified as of May 2026, with a warning that feed URLs change.

The catalog describes its coverage of US states as uneven. It gives priority to states with active privacy or consumer protection enforcement, and it observes that many state regulators publish only HTML pages. Where there is no RSS feed, its advice is to configure the regulator as "manual" or to set up web-page change detection.

Three state Attorneys General (AGs) offer RSS. California's feed, `https://oag.ca.gov/news/feed/729/oag.ca.gov`, needs no authentication and carries press releases, CCPA enforcement and multistate actions. Texas news releases come through `https://www2.texasattorneygeneral.gov/feeds/feeds.php?feed=pr`. Washington's page at `https://www.atg.wa.gov/news` lets a reader subscribe to separate feeds for news, AGO opinions and consumer alerts.

California also illustrates the other case. The California Privacy Protection Agency (CPPA) posts CCPA regulations, enforcement and advisories at `https://cppa.ca.gov/announcements/`, but no direct RSS URL was located. The catalog treats the agency's email list as its primary channel and suggests monitoring the page or entering items manually.

The remaining entries are flagged as HTML with no public RSS located: the AGs of New York, Illinois, Colorado, Connecticut, Virginia and Massachusetts, together with the New York Department of Financial Services (NYDFS). For New York's AG there is a workaround, since the catalog judges the monthly archive at `ag.ny.gov/press-releases-for-month` structured enough to scrape.